A rollback from adaptive thinking to extended thinking is available in the Claude API on Claude Opus 4.6 and Claude Sonnet 4.6. Extended thinking gives Claude a fixed token budget for reasoning, while adaptive thinking sets depth through `output_config.effort`. To go back, set `thinking.type` to `"enabled"` and supply `budget_tokens` again. Both models accept such requests, although extended thinking is deprecated on them. In the Python SDK:

```python
client = anthropic.Anthropic()

response = client.messages.create(
    model="claude-sonnet-4-6",
    max_tokens=16000,
    thinking={"type": "enabled", "budget_tokens": 10000},
    messages=[{"role": "user", "content": "What is 25% off $120?"}],
)
```